Claude Cookbooks (anthropics/claude-cookbooks) comes with three slash commands, which its CLAUDE.md says are available in Claude Code and in CI. Each one handles a different review task:

- `/notebook-review` reviews notebook quality.
- `/model-check` validates Claude model references.
- `/link-review` checks links in changed files.